**Letting Claude create a file with automatic approval in Python**

For a task such as "Create a hello.py file", a developer may want Read, Write and Bash approved in advance and file edits accepted automatically. The Claude Agent SDK for Python covers the first wish with `allowed_tools`, a permission allowlist that leaves unlisted tools available, and the second with the `'acceptEdits'` value of `permission_mode`.

```python
options = ClaudeAgentOptions(
    allowed_tools=["Read", "Write", "Bash"],
    permission_mode='acceptEdits'
)

async for message in query(prompt="Create a hello.py file", options=options):
    pass
```